An HTTP client outside the `ant` CLI needs the access token itself in order to use a CLI login with the Claude API. The CLI can output that token, taken from whichever profile is active at the time. After signing in with `ant auth login`, the command to run for it is `ant auth print-credentials --access-token`.